An indie game developer has finished the part of her Unreal app where playtesters join a Zoom call. Next she wants the session moderator to open the meeting from within the app, and she wonders whether hosting takes an extra credential.

It does. The Unreal Meeting SDK environment variables reference, part of the partner-built Zoom plugin in the GitHub repository anthropics/knowledge-work-plugins, lists `ZOOM_ZAK` as the host authorization token. Its requirement reads "Host start", so it is needed when a meeting is started as host.

The token is obtained differently from the SDK key and secret. `ZOOM_SDK_KEY` and `ZOOM_SDK_SECRET` are found under App Credentials in Zoom Marketplace, while `ZOOM_ZAK` comes through the Zoom REST API token flow. She plans that flow for the moderator, alongside `ZOOM_ROLE` set to `1`, the host signature role.